One-to-one direct messages with Claude in Slack work the same way after the switch to Claude Tag as they did before: they run on the user's own claude.ai account. Users who had already linked their claude.ai account keep that connection, and it is what powers their DMs. Claude Tag's shift to a shared identity applies to channels.